Claude Whiteboards, the beta shared board for thinking through ideas with Claude, accepts a dictated brain dump as input. The content might be a plan, a list of options, or a messy process. From it, Claude groups the ideas that are related, puts steps in order, and draws connections between the ones that depend on each other. Typing and sketching are also available as ways to add ideas.